`claude-mythos-5-2`, `claude-mythos-5-1` and `claude-mythos-5` are the default Microsoft Foundry deployment names for Claude Mythos 5.2, Claude Mythos 5.1 and Claude Mythos 5. All three have limited availability, and they run hosted on Anthropic with no Azure-hosted option. Requests to Claude Mythos models on Foundry authenticate with Entra ID tokens. A separate offering, Claude Mythos Preview, is a research preview that invited customers can use on Foundry.